The firm-associate path of the `/cold-start-interview` skill in Anthropic's claude-for-legal litigation-legal plugin has four parts. Part A covers the matter (2 min), Part B the theory (3–4 min), Part C seed documents (3–4 min), and Part D document review setup (1–2 min). Part A records the matter name, client, case number and court, the side (plaintiff or defendant), the partner and senior associate, the stage (pleadings, discovery, summary judgment, trial prep) and upcoming key dates. The partner and senior associate question is skipped for solo or small practices without hierarchy.